**Decision Guide: Sizing the Suspect Quantity with `ncr-writeup`**

The `ncr-writeup` skill, part of Anthropic's Claude for Manufacturing plugin, writes nonconformance reports and sets the suspect scope, meaning the parts a defect's cause could have reached, by reasoning outward from the suspected mechanism. These questions follow its rules.

**Were the parts made on one setup with no intervening tool change?** The whole run made on that setup is suspect.

**Does the suspicion fall on one material lot?** Every part made from that lot is suspect. The lot may span several work orders and several weeks.

**Is the process drifting?** The scope is a time window. Each end of the window is set by whatever evidence is actually available, not by convenience.

**Did a gage's calibration lapse?** Every inspection that gage performed since the lapse is in scope. The skill's reference describes this as one of the most common audit findings there is and says the scope is usually much larger than anyone first assumes.

**Was it a genuinely one-off event?** A dropped part or a single mis-load affects that part alone.

**One more check: is traceability complete?**

Traceability is the recorded link between parts and their lots. It is incomplete when no lot number was recorded, or when the lot was recorded only at the pallet rather than at the part. In those cases the skill widens the suspect scope and sets the field `traceability_complete` to false, with the reason attached. The widening persists: the downstream `root-cause-capa` skill carries the widened scope forward and never re-narrows it.